A Valuecase user who wants to create, manage and monitor digital sales rooms and onboarding spaces while talking to Claude needs Claude to be connected to the workspace where those spaces live. According to the Valuecase App listing on the Claude marketplace, the component that supplies this connection, and lets the work happen directly from the conversation, is called Valuecase MCP.